A developer writes a nightly Python script that produces user manuals for home appliances with Claude. Nobody watches the text arrive, so he prefers one plain call that returns the whole manual, and he wonders how high the output limit can go.

That limit is `max_tokens`, the Claude Messages API parameter that caps the response length. The Anthropic Python SDK requires streaming for `max_tokens` values above about 21k. A non-streaming request has to stay below that level, and 20000 fits:

```python
client = anthropic.Anthropic()

response = client.beta.messages.create(
    model="claude-opus-5-6",
    messages=[{"role": "user", "content": "Write a dishwasher user manual."}],
    max_tokens=20000,
)
```

If the manuals need a limit above roughly 21k tokens, the script has to stream the response, which the Python SDK does with `client.messages.stream`. For a script that keeps the single non-streaming call, `max_tokens=20000` sits under the threshold.